**Tool name prefixes in the Navan plugin for Claude**

The Navan plugin's listing in the Claude marketplace shows 24 tools, and each tool name begins with one of four prefixes:

```
company___user_
expense___admin_
expense___manager_
expense___user_
```

Most of the listed tools, 18 of them, start with `expense___admin_`. Three start with `expense___manager_`, two with `company___user_` and one with `expense___user_`. In every prefix, three underscores follow the first word, as in the full name `expense___admin_readCard`.